`breakdown-to-next-report`, a skill in Anthropic's Claude for Manufacturing plugin, justifies itself with a claim about MTTR (mean time to repair). In the skill's words, "The largest component of MTTR is usually not the repair; it is working out what is actually wrong." The chain takes on that diagnostic part, and afterwards it makes sure the answer "does not evaporate before the morning meeting" by feeding it into the next production report.